**Q: I've been paying for Claude Pro month by month since I signed up. Is there any cheaper way to keep the same plan?**

Yes. Switching your Claude Pro plan from monthly billing to annual billing saves money on the subscription. You make the change yourself from Settings > Billing, starting with the "Adjust plan" button next to your Pro subscription details. The annual price is displayed for you to review before you confirm.

The month you have already paid for is not lost when you move. Any remaining time on your current monthly subscription is credited automatically to the first invoice for the annual plan.